**Comparing the four example prompts for Claude's Human Resources plugin**

The marketplace listing for Human Resources, a people-operations plugin for Claude, shows four uses and pairs each with one example prompt.

| Use | Example prompt |
|---|---|
| Onboarding | "Create a 30-60-90 day onboarding plan for a new product manager" |
| Policy Guidance | "Summarize our PTO policy and how it applies to part-time employees" |
| Performance Review | "Draft a performance review summary based on this quarter's goals and feedback" |
| Compensation Analysis | "Benchmark our senior engineer compensation against market data" |

**Output requested.** The onboarding prompt asks for a plan laid out over 30, 60 and 90 days. Two prompts ask for summaries, one of a performance review and one of a PTO (paid time off) policy. A benchmark, meaning a comparison against a reference point, is what the compensation prompt requests.

**Material referred to.** The performance review is to rest on this quarter's goals and feedback. Compensation is to be set against market data. Policy guidance works from the organization's own PTO policy, which the prompt calls "our PTO policy." Onboarding is the one example that points to no existing material and gives only the role and the plan's format.

**People concerned.** A new product manager is the subject of the onboarding plan, senior engineers are the subject of the pay benchmark, and part-time employees are the group to whom the policy summary is applied. The performance review example names no role and is bounded by the quarter instead.